**Approval behavior in Claude Code 2.1.339**

Claude Code stops for approval at a permission prompt when an action needs your consent, and the session's permission mode affects how often that happens. Version 2.1.339, released on December 7, 2026, adjusted four points in that system.

The first concerns timing. Permission prompts and Claude's questions were changed to wait while you have an unsent message. You can answer once you have sent the message, cleared it, or stashed it with Ctrl+S.

The second concerns auto mode, which relies on a safety check. That check cannot always run. Version 2.1.339 made auto mode ask you in more of those cases instead of refusing. The change covers two kinds of decisions: actions, and new hosts that sandboxed commands try to reach.

The third went the other way and took a question out. Auto mode used to ask once before its first read outside the working directories, and 2.1.339 removed that one-time question. The block on such reads did not go away with it: the `permissions.blockReadsOutsideWorkingDirectories` setting still stops them. A person who relied on the question to keep auto mode inside the working directories should use that setting.

The fourth applies to plugin files. Edits to a plugin loaded from a local marketplace folder were changed to ask first, both in default mode and in accept edits mode. Being in accept edits mode therefore does not skip the approval for those particular edits.

To see whether an installation has these behaviors, check its version:

```
claude --version
```